**I'm migrating gradually, so I put `org:billing_attribution` and `offline_access` in the same pushed authorization request, hoping to add a refresh token. It comes back `invalid_scope`. Why?**

The deprecated scope can't be combined that way. In Claude Platform Linked billing (beta), `org:billing_attribution` has to be sent alone. A pushed authorization request that pairs it with `offline_access`, or with `billing:attribution`, gets `invalid_scope`.

To get a refresh token for the customer, leave the deprecated scope out of the request and ask for these two:

```text
billing:attribution offline_access
```

Your OAuth app needs `billing:attribution` and **Offline access** turned on in its **Permissions** tab in the Claude Console, plus a default workspace. A request sent in the few minutes after a scope change can also get `invalid_scope`, so wait and send it again.